**Q: Okay, so a variance gets flagged as material. Then what? I'm curious what Claude is actually told to do with it in Anthropic's finance plugin.**

The plugin's financial-statements skill gives Claude six steps for each material variance, meaning each one large enough to require investigation. First, quantify it in dollars and percent. Second, identify whether it is favorable or unfavorable. Third, decompose it into drivers such as volume, rate/price, mix, timing or currency. Fourth, provide a narrative explanation of the business reason. Fifth, assess whether the variance is temporary or represents a trend change. The last step is to note any actions required, and the skill names further investigation, a forecast update and a process change as such actions.